A Helm pre-install hook Job is how Anthropic's MCP tunnel chart (version 2.1.0, Claude Platform research preview) runs its setup component when programmatic access is used. The setup component is the part that authenticates through Workload Identity Federation, fetches the tunnel token, generates a CA and registers it with Anthropic. Because it is a pre-install hook, `helm install` blocks until the Job completes. Helm removes the Job automatically when it succeeds.